Large bodies of material are easier for Claude to cover methodically, with repeated criticism of its own findings, when the prompt prescribes a process. Ask Claude to form several competing hypotheses while gathering data, to record confidence levels in progress notes for better calibration, and to critique its approach and plan regularly. Have it also maintain a hypothesis tree or research notes file so information persists and stays visible. Anthropic calls this the structured approach for complex research tasks and suggests it for its latest models, in guidance covering Claude 4.6 and later and Claude Haiku 4.5.